A YUV420 frame has a Y plane of width × height bytes and U and V planes that each take a quarter of that size. To store such frames from a Zoom meeting, the Zoom plugin's Windows raw video capture guide writes Y first, then U, then V. Its destination is `output.yuv`, opened for output in binary append mode so each frame follows the last. The method doing this work is `SaveToRawYUVFile`.

```cpp
std::ofstream outputFile("output.yuv", std::ios::out | std::ios::binary | std::ios::app);

size_t ySize = data->GetStreamWidth() * data->GetStreamHeight();
size_t uvSize = ySize / 4;  // U and V are quarter size each
```